**Writing acceptance criteria for a ticket: "agent authenticates to our MCP server via WAG." What evidence counts as done?**

For a workload authorization grant (`wag`) credential in Claude Managed Agents (beta), the evidence comes from a live session:

1. Send the session a message that can't be answered without one of the MCP server's tools.
2. Confirm the tool call if it requires approval.
3. Find an `agent.mcp_tool_result` event in the session's events that contains the tool's output rather than an error.
4. Where the MCP server provides logs or a dashboard, check that the call is listed under the agent you expect.

Don't accept "the credential was created" as a criterion, because creation doesn't contact the server.